At month end, a property-management app drafts hundreds of tenant notices in Python through the Claude API. Some calls fail because the app sends too many requests, others because the API is temporarily busy. The developer wants to slow the queue in the first case and simply reschedule in the second, but one handler treats both alike.

Catching `anthropic.APIStatusError`, the Python SDK's base class for non-2xx responses, and comparing its `.type` string separates them:

```python
try:
    msg = client.messages.create(...)
except anthropic.APIStatusError as e:
    if e.type == "rate_limit_error":
        ...  # handle rate limiting
    elif e.type == "overloaded_error":
        ...  # handle overload
```

`"rate_limit_error"` is HTTP 429 and `"overloaded_error"` is HTTP 529. Overload is retryable. Rate limiting is retryable too, except when the 429 comes from a monthly spend cap. Other types match neither branch, so an `else` is needed to handle or re-raise them.